**I've always treated the version header as mandatory. Do I have to send `anthropic-version` when deleting a telemetry destination through the Claude API, and which value would I use?**

On the Delete a Telemetry Destination endpoint, `DELETE /v1/organizations/telemetry_destinations/{destination_id}`, the `anthropic-version` header is an optional string. Anthropic's example requests for this endpoint do include it, with the value `2026-10-21`:

```bash
curl https://api.anthropic.com/v1/organizations/telemetry_destinations/$DESTINATION_ID \
    -X DELETE \
    -H 'anthropic-version: 2026-10-21' \
    -H "Authorization: Bearer $ANTHROPIC_API_KEY"
```

The same header and value appear in the examples for Claude Platform on AWS and for Google Cloud (Anthropic managed), although those two use different hosts and different authentication. Running the request permanently deletes the destination.